Three minutes is the longest the Claude API allows for compiling schemas in a structured outputs request. Schemas that might use up that time are those that satisfy the explicit limit on strict tools yet expand into very large compiled results. A developer who hits this boundary should simplify the schema. The boundary is the 180-second compilation timeout, which the API enforces as a final limit after the explicit and internal complexity limits. Claude 5.5 and earlier models differ in some rules and limits.